Lucía runs IT for a regional bakery chain on the Team plan. A shift supervisor who never connected a Claude account keeps getting answers from Claude in a three-person Slack chat, weeks after his private messages to Claude hit their limit.

This is how Claude Tag works with no restriction set. A member without a connected Claude account can ask in a group DM, and the limits on such members' one-to-one DMs (7 days, $50 or a lower **Default spend limit**, 50 sessions) don't apply there.

A restriction on who can use Claude does apply in group DMs. An Owner opens **Claude's access > Channels > Slack**, selects the **Advanced** tab, and turns on the toggle under **Access**. On Team it is **Restrict to your organization**, and on Enterprise it is **Restrict to roles with Claude Tag access**. It applies to channels and DMs alike.